Sprinto, a Claude marketplace plugin that helps authorized organization users manage risks among other compliance work, lists these risk tools:

```
action__ADD_BULK_ORG_RISK_ITEMS
action__ADD_CUSTOM_ORG_RISK_ITEM
action__ADD_ORG_RISK_MITIGATING_NOTE
action__APPROVE_RISK_V2
```

Three of the four names start with ADD and refer to bulk risk items, a custom risk item and a mitigating note. The fourth starts with APPROVE and carries a V2 suffix.